**When a second sign-in is needed on an SSH host**

A user of a third-party (3P) Claude Desktop deployment who authenticates through Google or AWS IAM Identity Center and wants to code on a remote Linux or macOS machine should expect to sign in there as well. The extra step falls away only for Claude Models on Google Cloud (Anthropic managed) with default scopes, because the app then passes its sign-in token to administrator-allowed hosts. These rules came on 2026-12-31 with v20.12914.0, which gave such users Code sessions over SSH.